"Do we have to apply somewhere before we can start?" asks the co-founder of a small company building a phishing-awareness trainer for office staff. The team wants a prototype on the Claude API this week.

With Claude Fable 5.2 (`claude-fable-5-2`), no application is involved: on the Claude API, the model doesn't require access approval. The gated model is Claude Mythos 5.2 (`claude-mythos-5-2`), which is available only to organizations verified through one of Anthropic's verification programs, such as the Cyber Verification Program.

Since Claude Mythos 5.2 has the same capabilities as Claude Fable 5.2, the prototype can begin on Claude Fable 5.2 right away. If the company later wants Claude Mythos 5.2, it has two routes for requesting access: apply to the verification program that covers its use case, or contact its Anthropic account team.